**Q: My files already live on my server. Can my MCP App pass `resource_link` items to `app.downloadFile` and let Claude fetch them?**

No. Claude doesn't fetch `resource_link` items for the view, which is the rendered instance of your MCP App's UI, so omit them from the request. If you send only `resource_link` items, Claude refuses the request. Mixing links with real files isn't a safe workaround either, because Claude can also refuse that request. Put each file's data and name inside `contents` as an item with `type: "resource"`, using the `text` field for text or the `blob` field for binary data encoded as standard base64 with no `data:` prefix.